A network engineer at a furniture factory has been asked to prepare for an in-house agent that reconciles production logs. She needs to know which component starts each connection, and had guessed that the central server pushes jobs out to the machines doing the work.

In self-hosted Claude Managed Agents, that arrow points the other way. A deployment consists of one or more servers, their database, and your sandboxes. Inside your network, applications call the server using the SDK or the `ant` CLI. Workers, the programs that run the agent's shell and file tools, poll the server for work. The server writes its data to the database.

Model calls go from the server to the inference provider you configure, which is the Claude API by default. Each call carries the conversation so far, including tool inputs and tool results.